**Where does the traffic from an agent's web search actually originate? I figured my sandbox's network rules would catch it.**

In Claude Managed Agents (beta header `managed-agents-2026-04-01`), `web_search` and `web_fetch` run on Anthropic's servers, not in the sandbox. Whether your environment affects them depends on its type.

A cloud environment with `limited` networking does apply its `allowed_hosts` list to both tools. A cloud environment with `unrestricted` networking doesn't limit them, and neither does a self-hosted environment.

To narrow the reachable sites from the agent's side, set `allowed_domains` or `blocked_domains` on each tool's entry in the agent toolset. Under `limited` networking, those per-tool lists restrict the tools further, on top of `allowed_hosts`.